**We're building a live help widget and response time outranks everything else. Which Claude model, and which knob?**

Use Claude Haiku 5.5, whose model ID in the Claude API is `claude-haiku-5-5`. For speed-critical applications it has the fastest response times, and it still maintains high intelligence.

The knob is effort, which is Claude Haiku 5.5's main control over both speed and cost. Its `low` level is the fastest and also the cheapest. In a Python SDK call to the Messages API, these are the relevant arguments:

```python
model="claude-haiku-5-5",
output_config={"effort": "low"},
```

One caution on sequencing: it's better to get the prompt working well without model or prompt constraints first, then apply speed measures like these, so you know what top performance looks like.